`abofles-analyst` is the Analyse agent of the Abo Fles plugin, which is listed in the Claude marketplace. The plugin labels agents by side, and this one's side is Analyse. Its listing says it finds bugs, risks and gaps and compares options. What it returns is a set of ranked findings, each with a fix.